**Decision guide: what to ask the OneSignal plugin for Claude Code**

Once the OneSignal plugin is installed, its marketplace listing says the user describes a goal and Claude picks the right skill. The situations below pair the listing's suggested prompts with the capabilities it describes.

**OneSignal is not in the app yet.** Try "Set up OneSignal in this app" or "Add push notifications to my Expo app".

**You hold an Apple key that OneSignal needs.** Try "Upload my APNs .p8 key to OneSignal". Keys are the territory of the credentials skill, which takes you through the console steps for Apple APNs keys, Firebase Cloud Messaging, web push, email DNS records and SMS senders, and then uploads whichever keys it can.

**You want proof that everything works.** Try "Send me a test notification and confirm it arrived". The plugin's verify skill is built for this check. After building and running the app, it waits for the first real device subscription to register, sends a real test push, and looks to OneSignal's side for confirmation that the message was actually delivered.

**Messages are not arriving.** Try "Why isn't my Android push delivering?"

**You need information from OneSignal itself.** The plugin bundles the OneSignal MCP (Model Context Protocol) server, which gives Claude direct access to three actions: looking up users, checking delivery stats and sending test messages. Expect a single browser sign-in the first time Claude uses that server.